**Q: I was planning to leave our deadline and traffic numbers out of my first `/architecture` prompt so Claude thinks freely, then add them later. Is that the better approach?**

The `/architecture` skill in Anthropic's Engineering plugin advises the opposite: state constraints upfront. Its reason is that constraints shape the answer. It gives two examples, a deadline ("We need to ship in 2 weeks") and a load target ("Must handle 10K rps"). A first prompt that follows this tip might read:

```
/architecture Should we use Kafka or SQS for our event bus? Must handle 10K rps
```

The skill, which creates Architecture Decision Records or evaluates system designs, is part of the anthropics/knowledge-work-plugins repository.